The cost calculator for a crossword-hint app assumes each reply from Claude Opus 4.5 spends exactly 10,000 tokens on reasoning, since that number is in the request. Its developer also treats the number as a guaranteed ceiling. Measured usage keeps disagreeing with the spreadsheet.

The number is `budget_tokens`, from extended thinking, the deprecated Messages API setting enabled with `thinking.type: "enabled"`. It works as a target. Claude Opus 4.5, like other models supporting the setting, can finish thinking far short of it, and the value is not a cap either. The single hard limit is `max_tokens`.

For a worst-case bound, the calculator should use `max_tokens`. For typical usage, it should draw on the real counts that responses report in `usage.output_tokens_details.thinking_tokens`.